`StopCapture` ends one user's recording in the Zoom plugin's Raw Video Capture example for the Zoom Video SDK. When the user has entries in both the pipe map and the capture map, it unsubscribes the capture delegate from the raw data pipe, deletes the delegate, and erases both entries:

```cpp
pipeIt->second->unSubscribe(captureIt->second);
delete captureIt->second;

m_pipes.erase(pipeIt);
m_captures.erase(captureIt);
```

The `onUserLeave` callback also calls `StopCapture` for each departing user, and the destructor of the enclosing `MyDelegate` class deletes whatever captures remain.